**Is it true Carta Healthcare just puts abstractors' notes into prompts and skips building custom models?**

Yes, that matches how Hannah Glaser, Applied AI Applications Manager at Carta Healthcare, described it in Anthropic's April 2026 article. The company's clinical abstractors, the trained staff who turn patient records into registry data, "regularly hand us long explanations of how a specific data point works in practice," she said. She went on: "Instead of spending weeks translating that into data science models and custom code, we use that feedback directly in the prompts." The prompts in question drive Lighthouse, Carta Healthcare's data abstraction platform, which uses Claude to reason across clinical documentation.